Lena, a data engineer, runs a Claude Code add-on that approves certain tool calls for her. Midway through a task, Claude reports that one call was denied, even though her add-on had said yes to it.

Her add-on is a mod, plugin code that answers Claude Code events through hooks. The reason attached to the denial reads:

```text
the rules and hooks in your settings could not be checked for this call, so it is refused
```

This text comes from Claude Code's built-in guard, which can refuse a mod or one of its answers or calls. Here the guard was checking a call that a mod had approved, and the check itself failed, so the guard refused the call. The place this message appears is the reason Claude reads for the denied call.